**`group` object fields in Get Token Usage By Dimension**

`group` carries the dimension values of a row from Get Token Usage By Dimension, the beta Claude API endpoint `GET /v1/organizations/analytics/usage`. It has 22 fields: `actor`, `actor_type`, `agent_id`, `api_key_id`, `claude_project_id`, `claude_tag_category`, `claude_tag_user_id`, `context_window`, `deployment_id`, `environment_id`, `inference_geo`, `model`, `organization_id`, `product`, `rbac_group_id`, `service_tier`, `session_id`, `slack_channel_id`, `speed`, `tags`, `user_profile_id` and `workspace_id`. Fields such as `service_tier`, `session_id`, `speed` and `workspace_id` are populated only when that dimension is requested in `group_by[]`.